Priya runs the observability stack at a logistics company where some teams use Claude Code through Amazon Bedrock and others through a Claude for Teams subscription. She wants one way to see how many sessions people start, which tools Claude calls and how many tokens get consumed, whichever route a team uses.

Claude Code usage monitoring fits this split setup. It is an OpenTelemetry export covering sessions, tools and tokens, and it is available on all API providers: Claude for Teams and Enterprise, Claude Console, Amazon Bedrock, Google Cloud's Agent Platform and Microsoft Foundry. The analytics dashboard, by contrast, exists for Teams, Enterprise and Console. Because usage monitoring works across every provider, Priya can rely on the OpenTelemetry export for both her Bedrock teams and her subscription teams.